A freelance programmer notices that her client's call report comes back blank for some Zoom responses, because the list of calls arrives under a different key than her code expects. The `getCallHistory` function in the Zoom plugin's Phone API Service Pattern example (from Anthropic's knowledge-work-plugins repository) solves this by normalizing v2/v3-style Zoom Phone payloads for downstream code. After parsing the response into `data`, it chooses the rows with one expression:

```javascript
data.call_history || data.call_logs || []
```

The order sets the priority. The function uses `call_history` when the field is present, falls back to `call_logs` when it is missing, and otherwise works from an empty array, so the `.map` call that follows still has an array to run on. The fallback serves the example's goal of staying compatible with old payload fields while migrating.